Enterprise Frontier Safeguards (EFS) gives two instructions to a company that combines a Business Associate Agreement (BAA) with Anthropic and Legacy Zero Data Retention (ZDR). The first is to use EFS in a new organization. The second is a prohibition: don't confirm that the current organization is free of protected health information (PHI). That prohibition covers both channels, the Verification Portal and the account team. Keep both in mind when preparing to offer EFS to your customers, a beta capability.